`get_test_data(prompt_template, examples, custom_planning=None)` is the Python function in the Claude Cookbook recipe "Generate synthetic test data for your prompt template" that asks the Claude API for a test case, meaning a full value for each template variable. On the first call, the recipe passes an empty examples list and no plan. Claude (the recipe sets the model to `claude-sonnet-5-5`) therefore writes its own plan in `<planning>` tags and makes up the variable values with no examples to follow.

```python
planning_text = None
USER_EXAMPLES = []
result = get_test_data(prompt_template, USER_EXAMPLES, planning_text)
```